In Windows `cmd.exe`, a quoted URL placed first after `start` is taken as the window title. Opening a Claude Code `claude-cli://` deep link there therefore calls for an empty pair of quotes before the link:

```cmd
start "" "claude-cli://open?repo=acme/payments&q=review%20open%20PRs"
```

PowerShell users reach the same result, a new terminal window with Claude Code running and the prompt pre-filled, through `Start-Process`. Each command relies on Claude Code having registered its handler on the machine.

```powershell
Start-Process "claude-cli://open?repo=acme/payments&q=review%20open%20PRs"
```